**No single retention figure for every Claude API feature**

Because Anthropic's APIs and features differ in their storage needs, the questions "what is stored?" and "for how long?" get answered one feature at a time. A developer about to add a Claude API feature to an application can find the data it holds, plus the retention duration if a specific time to live (TTL) governs it, on the documentation page for that feature.